The DRACO team runs gave Claude Opus 5.5 at `medium` effort a tool for starting same-model helper agents on the Claude API. With no time-related prompt changes, the team finished the typical research task in about half the time of a single agent and scored 3.3 points lower (95% interval 2.1 to 4.6 lower). Adding a time-matters sentence and an elapsed-time clock then took off a further 17% of time and 20% of cost, for a score 1.6 points lower (95% interval 0.3 to 2.8 lower). The lead rarely started helpers.